Claude can draw on a prepared set of instructions by itself whenever a task makes them relevant. The instructions travel in a reusable package together with metadata, and scripts may be added but are not required. A package describing how to lay out a weekly status summary would be one example. On Claude Platform, a package of this kind is an Agent Skill.